# How to rename a Claude Tag Bundle credential

A Claude Tag Bundle credential is a secret that a Bundle holds for an outside service. Its human-readable label is `display_name`, and the Claude API's beta Update Bundle Credential endpoint can change it.

**Step 1. Collect both identifiers.** You need the Bundle's ID, which starts with `capp_`, and the credential's ID, which starts with `apc_`.

**Step 2. Choose a valid name.** It must fit on one line and be no longer than 255 characters.

**Step 3. Send only the field you are changing.**

```bash
curl https://api.anthropic.com/v1/organizations/claude_tag/bundles/$BUNDLE_ID/credentials/$CREDENTIAL_ID \
    -H 'Content-Type: application/json' \
    -H 'anthropic-version: 2026-10-21' \
    -H 'anthropic-beta: experimental-claude-tag-2026-10-21' \
    -H "Authorization: Bearer $ANTHROPIC_API_KEY" \
    -d '{
          "display_name": "Internal billing API"
        }'
```

This is a POST request. The other three body fields, `allowed_hosts`, `auth` and `path_prefixes`, are optional, and leaving them out leaves them as they were.

**Step 4. Check the response.** A 200 response returns the credential with the new `display_name` and the same `id` as before, because an update never replaces the identifier.

The request above carries no secret for the outside service. The secret has to be included in two cases: when the update lets the credential match requests that it did not match before, and when it changes a setting in `auth`. A rename does neither.

If you combine the rename with other changes in one body, remember that the update is all-or-nothing. A refusal of any one field means the new name is not saved either.